Akil — New York City, the Claude plugin for exploring NYC public records, lists several tools for budgets and spending. They include:

- `akil_budget_changes`
- `akil_budget_comparison`
- `akil_budget_measures`
- `akil_budget_proposal`
- `akil_capital_projects`
- `akil_borough_president_funding`

City contracts and spending is one of the subject areas that the plugin's marketplace listing names.